Code that parses a Claude Enterprise organization's list of blocked directory connectors finds three fields on each entry: the blocked connector in `directory_connector`, the time of setting in `created_at`, and a `type` that always reads `connector_request_block`. Each entry is a `BetaConnectorRequestBlock`. The beta List Connector Request Blocks endpoint of the Claude API returns these entries in its `data` array, beside a `next_page` token.